An IT administrator at a furniture manufacturer has Claude available through the company's Microsoft arrangement, and the developers want to use it from their terminals and editors. He is drafting a setup note and needs two answers: which switch selects that route, and who operates it.

The route is Claude Code on Microsoft Foundry. It is enabled by setting the environment variable `CLAUDE_CODE_USE_FOUNDRY`, and it is Anthropic-operated. The Claude Code CLI works there, as do the VS Code and JetBrains extensions, since these run on every provider. His note should also set expectations, because the authentication method determines which features are reachable. On Microsoft Foundry, web search, GitHub Actions, and GitLab CI/CD are available, whereas fast mode and Channels are not, and MCP tool search isn't supported on Foundry deployments hosted on Azure.